`GetWebIdentityToken`, an AWS STS API, returns an OIDC token that AWS signs and that asserts the IAM identity of the caller. The API relies on the workload's ambient AWS credentials, meaning the ones already available in its environment. As a result, a single Workload Identity Federation (WIF) integration with the Claude API serves Lambda, EC2, ECS, and EKS alike.